A manufacturer's maintenance-scheduling agent will run on the company's own servers, and the developer is choosing among three clouds for its model calls. He has assumed that the same contract governs all of them, and it doesn't.

For self-hosted Claude Managed Agents, the terms for model calls depend on the inference provider, meaning the service that answers those calls:

* **Amazon Bedrock or Claude Models on Google Cloud (Google managed):** your organization's agreement with that cloud provider applies, including its data retention terms.
* **Microsoft Foundry:** under both of Foundry's hosting options, Anthropic's data use terms apply to the calls, and Microsoft's terms also apply to your use of Foundry.

With Bedrock or Google Cloud, he reads the company's agreement with that provider. With Foundry, where Anthropic still operates the model and processes the calls, he reads both Anthropic's and Microsoft's terms.